The marketplace allowlist and blocklist of a Claude Team or Enterprise organization limit which Git repositories its plugin marketplaces come from. An organization can use either list or both, and neither is set by default. Once a list exists, Claude checks each Git repository that someone adds as a marketplace in claude.ai and refuses it if the lists don't permit it. A repository on both lists is refused. Items that aren't checked in claude.ai include Anthropic-built marketplaces under **Browse Anthropic sources**, marketplaces added before the lists were set or changed, and uploaded plugins.